Jun sells candles through an online store. Reordering means scanning a spreadsheet, guessing quantities, writing to each supplier, and remembering afterward to record the orders for bookkeeping.

The `/restock` skill in Claude's Small Business plugin handles that chain. It works out what to reorder, drafts the purchase orders and the supplier emails, and logs them in the books. It does this by running two other skills, `inventory-planner` and `ap-processor`, with Jun deciding between steps. Its tools are Expensify, Gmail, Google Calendar, Intuit QuickBooks, NetSuite, Notion, Ramp, Shopify, Square, Xero and Zoho Books. Jun types `/` in the chat bar and selects `/restock`, and Claude shows the drafts before anything sends. The plugin requires a Pro, Max, Ultra, Team or Enterprise plan.